**Q: I'm confused. I've read that Clio anonymizes everything and staff can't see raw conversations, but also that Clio results link to accounts. Which is it?**

Both statements are accurate, because they describe different versions of Clio, Anthropic's data analysis system. When Clio is used for research or aggregate product-usage analysis, it automatically anonymizes and aggregates information, and it gives Anthropic employees no access to raw user conversations or customer-specific data. Those protections are described for those uses.

The separate version of Clio is safety-focused and helps Anthropic improve its safety systems. Its results can be linked to individual accounts. The protection there is strict access control: only a small number of authorized staff can view the results.